# Worked example: two variance requests and what they mean for spend

Priya works in finance at a company with a Claude Enterprise organization on usage-based billing. She uses unified Claude, which puts chat and Claude Cowork together in one experience.

**Request one.** Priya has finished working out the quarter's variances. She shares them and asks Claude to help her draft a summary. Claude responds, and she decides what to do next. This back-and-forth is chat.

**Request two.** For the next round, Priya directs Claude to the budget and the actuals. Claude runs the variance analysis, drafts the findings as a one-page memo, and gives it to her to review. Because Claude ran code or worked with files and returned finished work, this counts as agentic work.

**The admin's view.** Tom is an Owner of the organization. Moving to unified Claude leaves pricing usage-based, so the bill reflects what members like Priya do. The second request may well use more tokens than the first, since agentic work can be heavier than a quick chat, depending on the task. Tom's spend controls were configured while chat and Cowork were separate, so he decides to revisit them.

**Seeing request-level detail.** Tom wants to know what Cowork requests look like in his organization. His team already runs an observability tool, so they use OpenTelemetry to stream Cowork events into it. For each request, the events report the model, the token counts, an estimated cost, and the duration. Tom can read those values alongside what he already knows about his teams' tasks before he changes any control.